**Q: In the Claude Agent SDK's AskUserQuestion previews demo, how does the answer someone clicks in the browser get back to Claude?**

It travels through the `canUseTool` callback on the server. In the AskUserQuestion HTML previews demo (TypeScript, anthropics/claude-agent-sdk-demos), `server.ts` defines `canUseTool`, which fires when Claude calls `AskUserQuestion`, the tool for clarifying questions. The callback intercepts that call, sends the question on to the browser over WebSocket, and waits until the user picks an option. It then returns:

```ts
{ behavior: "allow", updatedInput: { questions, answers } }
```

The user's choice reaches the SDK in `updatedInput.answers`, returned together with `questions`, and the SDK continues from there.